To review a proposal before Claude Code's `/init` command writes anything, use its interactive flow. That flow opens by asking whether to set up CLAUDE.md files, skills or hooks. A subagent then explores the codebase, follow-up questions cover what is missing, and no file is written until you have seen the proposal. It is enabled by giving an environment variable the value `1` ahead of running `/init`, in your shell or a settings file's `env` block. Nothing besides `/init` is affected, so unsetting it afterward is unnecessary. The variable is `CLAUDE_CODE_NEW_INIT`.